Some questions can only be answered by looking at every account, every conversation or every record across a company's tools, and that is more data than Claude can read by itself. Questions of that size are the stated use case for a plugin on the Claude marketplace that loads, stores and analyzes large datasets in bulk. The plugin's name is Rippit.